Why does a board-game rules helper start answering sooner for a small card game than for a sprawling war game? Its developer sends the full rulebook with each question to the same model on the Claude API, and the delay before anything comes back differs by game.

That delay is time to first token (TTFT): how long after a request is sent the response starts, even when the first token is thinking. It has two parts. One is a floor that depends on the model. The other is the time to read whatever part of the prompt isn't cached. With the model unchanged, the two games share the floor, and the longer uncached rulebook adds reading time. Caching the rulebook targets that second part only, and its gain in seconds can be too small to see, so he times it before relying on it.